**Q: New to this. Should I send every question, even quick one-fact lookups, through a frontier planner with cheap workers in Claude Managed Agents?**

No, narrow questions don't repay the split. The orchestrator pattern works by moving a large amount of mechanical reading from the frontier model's rate to a cheap worker model's rate. A narrow question involves too little reading to shift, so there is little to gain, and each worker thread still pays a fixed setup overhead. The pattern is aimed at read-heavy jobs. The Claude Cookbook example verifies twenty facts against authoritative sources, which pulls hundreds of thousands of tokens of web pages through a model.